**Q: My understanding is that the Swagger Contract Testing plugin uses one agent to write Pact tests and a different one to critique them. Have I got that right?**

You have. In the Swagger Contract Testing plugin on the Claude marketplace, the pact-generator agent does the writing. It generates new Pact consumer tests and provider state handlers, and it can work from existing code, OpenAPI specs or example request/response pairs. The critique comes from the pact-reviewer agent, which reviews Pact consumer tests and provider verification code. One reason to invoke pact-reviewer is to audit existing pact tests for best practice violations.